Retyping an instruction such as "review this code for security vulnerabilities using OWASP standards" or "format this analysis with executive summary, key findings, and recommendations" in conversation after conversation is a sign that a prompt is no longer the right tool for Claude. To avoid explaining the procedure again and to get consistent execution, Anthropic's March 5, 2026 guide "Skills explained" advises turning the recurring instruction into a Skill, a folder of instructions, scripts and resources loaded when a task needs it.